Marek, a backend developer, has Anthropic's agent-sdk-workshop repository on his laptop. He wants to try the exercise about handling help desk tickets, and he has been clicking through folders looking for something to launch.

The exercise he wants is the customer-support breakout, in which he builds a tier-1 support agent that triages tickets, searches a knowledge base, and either resolves or escalates each one. He starts it with the `workshop` command, run from the root of the repository:

```bash
./workshop breakout customer-support
```

If his terminal is in one of the subfolders he was browsing, he should return to the repository root first. The scenario gives the agent four open tickets, T-1047 to T-1050, and a good first test prompt is "Work through all open tickets in priority order."